Up to 20 workers or specialists can be named in advance as delegates for a Claude Managed Agents (beta) agent, and naming them is optional while `subagents.inline_agents` stays at its enabled default. This list of delegates is known as the roster. In a `multiagent` block of type `multiagent_20261001`, it goes in the `predefined_agents` array under `subagents`, where the dots represent the agents:

```text
subagents: {"type": "enabled", "predefined_agents": [...]}
```